An engineering lead runs three separate AI helpers in Claude Code: one reviews pull requests, one writes tests and one audits dependencies. All three need her team's security checklist, and she is about to paste it into each helper's configuration.

Those helpers are subagents, which are specialized assistants with their own context windows, system prompts and tool permissions. Anthropic's guide "Skills explained" (March 5, 2026) advises against building shared knowledge into them one by one. When several agents or conversations need the same expertise, such as security review procedures or data analysis methods, the guide says to create a Skill, a folder of instructions, scripts and resources that Claude loads when relevant. The reason is that Skills are portable and reusable, while a subagent is purpose-built for a specific workflow. She should write the checklist once as a Skill and keep each subagent focused on its own job.